A customer who already has a user profile needs no new one to be put forward for Enterprise Frontier Safeguards (EFS) by API; the platform just marks the existing profile as eligible. For a customer with none, the platform either creates the profile and marks it in a second call, or does both in one request. The call that sets the mark isn't unique to EFS. It is the same request as for zero data retention (ZDR).